"Better to send everything" was the thinking behind the login link in a marine-weather app for sailors. It fills in each field the developer had seen in any Claude authorization request, including a placeholder reference to a request that was never submitted.

Signing in with Claude, in beta, calls for a leaner request. Three parameters should be removed because sign-in doesn't use them: `connection_type`, `connection_auth_target`, and `user_profile_id`.

The fourth, `request_uri`, is conditional. It belongs in the authorization URL only after a pushed authorization request (PAR), where the app first sends its parameters in a request body to `https://auth.claude.com/v1/oauth/par`. Its value must be the one that the PAR endpoint returned. The weather app uses a standard request with its parameters in the query string, so it drops `request_uri` too.